**We have a Go worker and a PHP web app that both need Claude Managed Agents. Can I use the same accessor in each?**

No, the two Anthropic SDKs spell it differently. In the Go SDK, agents are reached with capitalized names:

```go
client.Beta.Agents
```

The PHP SDK uses lowercase names joined by arrows:

```php
$client->beta->agents
```

Both go through a beta segment, since Managed Agents support in the SDKs is beta. Type names are closer across the two languages: Go's event types and PHP's params both start with `BetaManagedAgents`. Look up method signatures in each language's own repository, `anthropic-sdk-go` and `anthropic-sdk-php`, both under `github.com/anthropics/` on GitHub.